In Anthropic's financial-services GitHub repository, the investment-banking plugin's datapack-builder skill assigns a cell format to each real estate and hospitality metric in a data pack, which is a standardized Excel workbook of company financials. Rooms and square footage appear as plain numbers. Occupancy and cap rates appear as percentages. ADR (Average Daily Rate), RevPAR (Revenue per Available Room) and NOI (Net Operating Income) take currency format.